**Odd one: my agent ran `grep` on a file, found a docs URL, and then `web_fetch` wouldn't open it. Is that a bug?**

It is expected behavior in Claude Managed Agents, which is in beta. `web_fetch` opens only URLs that have appeared in the session through certain places, and output from `bash` or the other sandbox tools, such as `grep`, is not one of them. A URL also stays off limits if it shows up only in the system prompt, in the agent's configuration (entries in `allowed_domains` included), in Claude's own output, in an MCP tool result, or in a file attached to a user message. The fix is simple: when the agent has to fetch a URL that hasn't appeared in the session yet, put that URL in the text of a user message.